To look for a flight, a hotel, an Airbnb stay, a restaurant or something to do while talking with Claude, a traveler can connect a plugin from the Claude marketplace. The same connection lets Claude locate a detail somewhere in the traveler's trips or travel documents. That plugin is Tineo, which needs an account and does not make reservations when its itinerary is updated.